**Is there a Claude plugin for building and shipping Agentforce agents, or just for writing the agent files?**

There is one, and it goes well beyond authoring. Agentforce ADLC is a plugin listed in the Claude marketplace on claude.com, and its name stands for the Agentforce Agent Development Life Cycle. The listing describes its scope as the whole cycle for `.agent` files, the files that hold Agentforce Agent Script: author, discover, scaffold, deploy, test, secure and optimize. Writing the files is therefore only the first of seven activities it names. To cover that range, the plugin bundles skills, agents and hooks.